A build script for a genealogy site's family-story writer rejects any optional switch on the `anthropic` crate that isn't on an allowlist. The developer made the allowlist by copying the table on the Rust SDK documentation page, and she labeled it "everything the crate offers."

That label is inaccurate. The table of Cargo features, the crate's optional build switches, names `admin`, `schemars`, `bedrock`, `aws`, `vertex`, `google-cloud`, `foundry`, `opentelemetry-0_33`, `test-util` and `native-tls`. The Anthropic Rust SDK has more features than these, and the others are listed in its docs.rs reference at https://docs.rs/anthropic. She reads that reference and relabels her list as the features her team has approved so far. Whichever place a name comes from, it is enabled with `cargo add anthropic --features <feature>`. The SDK is in beta, so she revisits the list at upgrades.